**Signing Bedrock requests from `ant` with AWS credentials**

Requests that the Claude Platform CLI, `ant`, sends to Amazon Bedrock are signed with any credentials located by the AWS default credential chain. An IAM role, environment keys and a profile named in `AWS_PROFILE` all qualify. One variable overrides this signing: if your shell exports a Bedrock bearer token, `ant` sends that token in place of a signature. To go back to signing with AWS credentials, remove that variable, which is `AWS_BEARER_TOKEN_BEDROCK`.

```sh
unset AWS_BEARER_TOKEN_BEDROCK
```